**Getting Claude API version `2026-10-21` in PHP**

To have PHP requests run on Claude API version `2026-10-21`, look at which release of the Anthropic PHP SDK is installed. With this SDK, a change of API version comes through a major version upgrade of the package. The release where `2026-10-21` first appears is 1.0.0, so an application on an older release reaches that API version by upgrading to it.